An ID that starts with `tnl_` identifies a tunnel in the Claude Tunnels API, while one that starts with `tcrt_` identifies a tunnel certificate, meaning a CA certificate attached to a tunnel. To look up a certificate, pass the `tnl_...` string as `tunnel_id` and the `tcrt_...` string as `certificate_id` in this path:

```
/v1/tunnels/{tunnel_id}/certificates/{certificate_id}
```

These are the two path parameters of Get Tunnel Certificate. Being part of a research preview, that endpoint needs `anthropic-beta: mcp-tunnels-2026-06-22` and can change with no deprecation period.